**What the Smartsheet connector's listing claims**

The Smartsheet connector, according to its listing in the Claude marketplace, "eliminates manual data entry and repetitive updates, letting you focus on decisions while Claude handles the details." The same listing describes the connector as offering AI that understands a user's Smartsheet data and can act on it. These statements about reduced manual work are the listing's own description of the connector's benefit for project management.